**File targets in Claude connectors: address rules**

A target is an object that a remote MCP server returns to tell Claude where to send one file (an upload) or get one file (a download). It belongs to the experimental MCP extension `io.modelcontextprotocol/files`, which can have breaking changes. The target's URL uses `https` on port 443, and its host name resolves to public IPv4 addresses. The certificate comes from a public certificate authority. The connection uses TLS 1.3, or TLS 1.2 with an ECDHE suite that uses AES-GCM or ChaCha20-Poly1305. Where possible, the host is on a domain that the developer owns.